# The Pieces of a Claude Plugin

A developer who builds for people who use Claude builds a plugin. The plugin is a package, and its contents can be any mix of an MCP connector, skills, commands, agents, and interactive UI on the connector. No single piece is mandatory. A plugin that holds nothing but a connector is complete, and so is one that holds nothing but skills.

**The connector provides access.** When Claude has to read from a product or act in it, the plugin needs an MCP connector. The connector points at a remote MCP server, which the developer writes and hosts and which carries the product's tools. If those tools operate on the user's own account, the server uses OAuth sign-in.

**Skills provide method.** Given only a connector, Claude has to infer the workflow from the names of the tools, and the result follows however each user happens to phrase a request. Skills record the order of steps, the defaults, and a description of good output, so Claude uses the product as its maker intended.

These two roles complement each other, which is why most plugins for a product ship both. Everything is packaged together, so a single listing gives people all of it. The exception is a connector with a handful of well-named tools that Claude can use without guidance, which may not need skills at all.

**UI extends the connector.** An MCP App is interactive UI, for example a form or a chart, that the connector displays in the conversation. Like commands and agents, it is optional.